**Q: Which metadata fields change in `intervention_metadata.json` when the clinical-trial-protocol skill finishes its operations step?**

Two of them. The clinical-trial-protocol skill, part of Anthropic's healthcare plugin in the GitHub repository anthropics/healthcare, has a Step 4 subskill called Clinical Protocol Operations and Statistics. Near the end of that subskill, Claude is told to update `waypoints/intervention_metadata.json` by adding the string "04-protocol-operations" to the `completed_steps` array and setting `protocol_status` to "sections_complete". The first change records that Step 4 is done. The second marks the protocol's sections as generated, with the final concatenation into one document still pending in Step 5.